A mounted repository counts as part of the agent's trust boundary in Claude Managed Agents (beta). The skills in its `.claude/skills` directory are agent instructions, and the platform loads them at session start without a review step. Anyone who can commit to the repository can add a new skill or change an existing one. That ability can come through an external pull request that gets merged, a dependency that has been compromised, or a contributor's access. Mount only GitHub repositories that you trust.